**The `bin/` directory of a Claude Code plugin**

`bin/` is the default location for a Claude Code plugin's executables. While the plugin is enabled, the files in it are on the Bash tool's `PATH`, which lets Claude run them as bare commands: `bin/deploy-tool` is invoked as `deploy-tool`. The directory limits where the plugin can be installed. Neither claude.ai nor Cowork installs a plugin that has `bin/`, and this holds even for a plugin distributed through claude.ai organization settings.